# Incident review: a teammate's upload reached live agents

This illustrative review concerns a service that calls the Claude Messages API with prompt caching and one custom Agent Skill, a folder of instructions and scripts uploaded to the team's workspace.

**What happened.** A colleague published a new version of the Skill with revised instructions and a reworded description. Production requests began running it at once, and cache misses appeared.

**Cause.** The service's `container` entry had no `version` field. Omitting the field, like setting it to `"latest"`, selects the newest version, so an upload from any member of the workspace takes effect on live agents immediately. The misses had the same origin: under `"latest"`, a newly published version can invalidate the cached prefix when it alters the Skill's description.

**Finding the version in use.** The team's Skills API calls carry no `skills-2025-10-02` beta header, so the Skill's newest-version pointer is `latest_version_id`, a value such as `"skver_01AbCdEfGhIjKlMnOpQrStUv"`. A single call resolves it:

```
GET /v1/skills/{skill_id}/versions/latest
```

A client still sending the beta header would instead read `latest_version`, an epoch-microsecond string like `"1759178010641129"`.

**Referring to the earlier version.** Without the header, URLs name a version by its `skver_...` ID, where the beta used the epoch-microsecond string. The team's notes from the beta period held an ID beginning with `skill_version_`, and IDs of that kind are accepted as input.

**Fix.** Production now pins a specific version ID. Skill updates no longer alter deployed behavior, and description edits in new versions no longer disturb the cached prefix.